Olivier Grenet, CTO and co-founder of Wedia, summed up his view of Claude in Anthropic's case study of the company: "Claude lets clients do in seconds what used to take hours. It puts AI power in creatives' and marketers' hands through an intuitive experience they can trust." Wedia provides digital asset management (DAM) solutions and uses Claude in its platform to generate image metadata.